No shorter storage period for Security posture attestations in claude.ai comes from an organization's data-handling settings. The fields (control, value, dates, account) and any saved comment (the written answer) are kept just as long with such a setting as without it. The settings for which this holds are customer-managed encryption keys (CMEK), a HIPAA-ready Enterprise plan, and zero data retention (ZDR) for Claude Code. In the ZDR case, both parts of the attestation remain stored.